Diego finishes signing in to a design tool's server from `/mcp` in Claude Code, but the connection still fails. The message names only `https://mcp.example.com`, and he worries that the `/mcp` path has vanished from his configuration.

The shortened address is intended. When authentication from `/mcp` completes and the MCP (Model Context Protocol) connection still fails with an HTTP status or a transport error code, Claude Code adds that code and the origin of the server's URL to the message. The origin is the scheme and host, plus the port when the URL names one. The path and query never appear.

For a server in the local, project, or user scope, or in managed MCP configuration, the host is shown as written, so a `${VAR}` reference there stays unexpanded. If the failure has no status or error code, Claude Code shows the error text without the origin.